`@zoom/meetingsdk` is the npm package that provides Client View, the full-page meeting interface of the Zoom Meeting SDK for Web. The Zoom plugin's Client View skill installs it with the `--save` flag and then imports `ZoomMtg`, the singleton that drives Client View, as a named export:

```bash
npm install @zoom/meetingsdk --save
```

```javascript
import { ZoomMtg } from '@zoom/meetingsdk';
```